**Q: I know a publicly editable `CLAUDE.md` shouldn't get operator authority. So I paste it into the user's message text instead. Good enough?**

No. If other people can edit the text and your user wouldn't expect Claude to trust it, the text of a user message is off limits too. The concern is indirect prompt injection, where instructions planted in outside content reach Claude. Such text, whether a shared `AGENTS.md`, a `CLAUDE.md` or stored memory, must stay out of `role: "system"` messages, out of user message text and, in new conversations, out of the top-level `system` prompt.

The one place for it in a Claude API request is a `tool_result` block, the block that holds a tool's output, including for the first version you load. A file your user does expect Claude to follow can go in a user message.